**I want to cap connections on our self-hosted Claude Managed Agents server. I assume extra clients get rejected and health checks are exempt?**

Both assumptions are wrong. `server.max_connections` (`CMA_SERVER__MAX_CONNECTIONS`) limits how many connections the server holds open at one time on its listen address, `server.addr`. Once the cap is reached, a new connection waits until an existing one closes or until its own client gives up.

Health probes count toward the cap, and so do event streams and worker polls. That matters on Kubernetes, where the kubelet restarts a pod if its probes wait too long, so a cap that is too tight can lead to restarts. The default is `0`, which means unlimited.